**Safely reading structured data in Python (Claude Agent SDK)**

To avoid acting on a failed run, Python code should accept an agent's JSON only when three conditions hold together: `message.subtype == "success" and not message.is_error and message.structured_output`. Runs left with no valid output after multiple attempts go to an `elif` on `"error_max_structured_output_retries"`, and any other result is an error or lacks structured output. These checks apply to the `ResultMessage` yielded by `query()`, iterated within `try/except`, with the schema supplied through `output_format`.

```python
import asyncio
from claude_agent_sdk import query, ClaudeAgentOptions, ResultMessage

count_schema = {
    "type": "object",
    "properties": {"total_count": {"type": "number"}},
    "required": ["total_count"],
}


async def main():
    try:
        async for message in query(
            prompt="Count the TODO comments in this codebase",
            options=ClaudeAgentOptions(
                output_format={"type": "json_schema", "schema": count_schema}
            ),
        ):
            if not isinstance(message, ResultMessage):
                continue
            if message.subtype == "success" and not message.is_error and message.structured_output:
                print(message.structured_output)
            elif message.subtype == "error_max_structured_output_retries":
                print("No valid output after multiple attempts")
            else:
                print("Error result or no structured output")
    except Exception as error:
        print(f"Session failed: {error}")


asyncio.run(main())
```